The `oncall-handoff` report template, part of Anthropic's claude-tag-oncall plugin, counts a workaround as unfinished work. Its wording is: "A workaround holding the system together is an open item: say what removes it and when." The workaround therefore gets a line under Open items, the report's list of matters passed to the incoming oncall, and that line has to name both the thing that will remove the workaround and the time it will happen.